Before pointing a new application at a Claude workspace that another team created, Jamal, a backend developer at a fitness app company, wants to check whether his requests need to carry anything extra.

One thing to check is `user_profile_id`, a read-only attribute of the `anthropic_beta_workspace` data source in the Anthropic Terraform provider (public beta). It holds the ID of the user profile attached to the Workspace, or null if the Workspace has none. Jamal looks it up with the Workspace's ID:

```hcl
data "anthropic_beta_workspace" "shared" {
  workspace_id = var.workspace_id
}
```

If `user_profile_id` comes back with a value, the rule is strict: every inference request through a Workspace that has a user profile must name that profile. If it is null, the Workspace has no profile for his requests to name.